**Getting a directory group's members into an organization**

Suppose members of a group synced over SCIM appear under Synced, not routed in Claude for Government. The tenant administrator places them by adding a provisioning rule for that group. Some members may stay unplaced afterward: accounts that belong to no organization, people whose email domain is unverified, and people waiting because the seat tier mapped to them has no free seats. Check the group's membership first, since members with an existing account in a different organization can be moved by the rule. Primary Owners are exempt from that move.